The `daily-production-report` skill in Anthropic's Claude for Manufacturing plugin normally shows output against plan by line, cell and product, with variances. That comparison depends on a planning export. Without one, output against plan cannot be computed, so Claude reports actual output in the morning report and says that plan comparison was unavailable.